Endpoints, parameters and behavior that an OAuth app relies on today for signing users in with their Claude accounts may be different later, and the feature might not be suitable for production use. Two sets of terms govern it: the developer's own agreement with Anthropic (the Commercial Terms of Service are one such agreement) and the Service Specific Terms. These conditions come from its prerelease status on Claude Platform, where signing in with Claude is classed as a Beta Service.